**Q: What does the Amazon Redshift Data API offer for exploring databases, schemas, tables and columns?**

It has four catalog actions, listed in the `redshift-api` skill reference of Anthropic's claude-tag-plugins repository. Each one takes the connection fields (the target cluster or workgroup, an auth method and `Database`) plus `MaxResults` and `NextToken` for pagination.

- `ListDatabases` returns `{"Databases": ["dev", "prod", ...]}`.
- `ListSchemas` takes `SchemaPattern` and returns `{"Schemas": ["public", ...]}`.
- `ListTables` takes `SchemaPattern` and `TablePattern` and returns `{"Tables": [{"name", "schema", "type"}]}`.
- `DescribeTable` takes `Schema` and `Table` and returns `TableName` with a `ColumnList` of ColumnMetadata objects, which describe the columns.

`DescribeTable` is paginated too, so a table with many columns can span pages.